Prompt caching combined with the Batch API provides significant cost savings compared to standard Claude API calls. Each feature addresses a different part of the bill: caching reduces what repeated context costs, and batching discounts tasks that aren't time-sensitive. The price of a cache read varies by Claude model, so the size of the caching saving depends on which model handles the requests.